**Why is the tool input empty when the block starts?**

*Streaming from the Claude Messages API. Tool call opens with `input: {}`. Bug?*

No, that is expected. The `content_block_start` event that opens a `tool_use` block (a tool call) tells you which call this is and which tool it targets, through `id` and `name`. Its `input` is an empty object at that point:

```sse
event: content_block_start
data: {"type":"content_block_start","index":1,"content_block":{"type":"tool_use","id":"toolu_01T1x1fJ34qAmk2tNTrN7Up6","name":"get_weather","input":{}}}
```

The real arguments come afterward, in `content_block_delta` events with the same `index` and a delta type of `input_json_delta`. Record `toolu_01T1x1fJ34qAmk2tNTrN7Up6` and `get_weather` from the opening event, then build the input from the deltas instead of reading it from the start event.